**Q: Claude sometimes wraps its JSON in a friendly sentence and my parser chokes. Does the Claude API have a special endpoint or tool that fixes this?**

What you want is structured outputs, and it's neither a new endpoint nor a tool. It's an enhancement to the Messages API that you already call. You supply a JSON schema, and Claude's response is held to it. The same capability can apply to the response format, to the validation of tool parameters, or to both in one request.

The guarantee has a condition: a response that *finishes normally* is valid and parseable. A safety refusal (`stop_reason: "refusal"`) may not match the schema, and a response stopped at `max_tokens` may be incomplete, so check `stop_reason` before you parse.